A developer configuring a Rivet-based Zoom integration needs consistent names for the values that go in a `.env` file. The partner-built Zoom plugin for Claude supplies a standardized set, split into core keys such as `RIVET_CLIENT_SECRET` and port keys such as `RIVET_TEAMCHAT_PORT`, all sharing the `RIVET_` prefix. The list is titled "Rivet SDK Environment Variables" and belongs to the plugin's Rivet SDK skill, in the GitHub repository anthropics/knowledge-work-plugins at `partner-built/zoom-plugin/skills/rivet-sdk/references/environment-variables.md`.

```env
RIVET_CLIENT_SECRET="..."
RIVET_TEAMCHAT_PORT=4002
```